**How to design agents that can take on bigger problems**

Anthropic's November 3, 2025 article "Building AI agents for startups" names three capabilities that a startup should build in from the start when it moves agents onto larger challenges. The steps below follow that guidance.

1. **Build with modularity.** Structure the system so that components can be swapped and capabilities added without rebuilding everything. Anthropic's reasoning is that a startup's needs will evolve, and a redesign from scratch throws away the progress already made.

2. **Make agent decisions visible.** Add observability, meaning the ability to trace exactly how an agent reached a conclusion, from day one. A team needs that trace when something goes wrong or a decision seems off. The article warns that retrofitting observability into complex agents is painful.

3. **Keep humans in the loop where it matters.** Autonomy is powerful, the article says, but some decisions require human judgment. Design the agent to flag specific situations for approval. Avoid the two extremes of an agent that proceeds automatically on everything and one that proceeds automatically on nothing.

Anthropic argues that these three capabilities are what separate agents that get more responsibility from agents that stay stuck handling simple tasks. It also notes that building them takes time and experience, and it gives this as the reason that starting small matters so much for a startup's first agent projects.